Suppose you create ten test sessions on self-hosted Claude Managed Agents under Docker Compose, the development stack, and send none of them a message. A further session's tool calls will then wait, because creation alone claims capacity and each unmessaged session can hold on to it for as long as an hour. The ceiling is 10 session containers running together. It comes from the stack's 10 workers, each of which handles a single session's container at a time.